To ground a protocol's adverse event text in what is known about the drug, biologic or device being studied, authors should both review and cite the documents that describe it. Device labeling, the package insert, the IB (Investigator's Brochure) and the literature are given as examples, alongside any other applicable description of the intervention. This instruction is found in Section 8.3 of the NIH/FDA clinical protocol template, an asset of the clinical-trial-protocol skill in Anthropic's anthropics/healthcare repository on GitHub.